Before a Zoom Video SDK frame crosses from one thread to another in a WPF app, the image object has to be made thread-safe. The Zoom plugin's Windows UI Integration Guide, in Anthropic's knowledge-work-plugins GitHub repository, handles this as the last operation before returning the image, whether that image is a `BitmapImage` or a `WriteableBitmap`. The call that provides cross-thread safety is `Freeze()`:

```csharp
writeableBitmap.Unlock();
writeableBitmap.Freeze();  // Thread-safe
```